**Migration checklist: adding client-side summarization to a loop that has a task budget**

This checklist is for a Claude API agent on `claude-opus-5-6` that already uses task budgets (beta, header `task-budgets-2026-03-13`), an advisory token allowance for an agentic loop, and is about to start summarizing old messages in its own code.

*Before the change.* The loop resends the full, uncompacted conversation on each request. It is correct for `task_budget` to hold just `type` and `total`, with `remaining` omitted, because the server tracks the countdown from the history it receives.

*After the change.* The history the server receives no longer shows the work that was summarized away, and the server does not remember it. Work through these items:

1. Add a counter for the token usage of messages your code has removed.
2. Update that counter inside the summarization step and nowhere else.
3. Exclude the summary from the counter. It stays in the outgoing messages, so the server charges it to the budget already. The same goes for any messages you kept.
4. Send `remaining`, computed as `total` minus the counter, on the first request that carries the rewritten history. Skipping this step resets Claude's countdown to `total`.
5. Keep sending the same `remaining` on all later requests. Its value holds steady until the next time you replace the history.
6. Search the loop for any code that lowers `remaining` after each response and delete it. Decrementing while resending history under-reports the budget, and Claude finishes earlier than the budget allows.

Loops in the same codebase that still resend everything need none of these edits and should continue to leave `remaining` out.